**Q: Checking my memory of the initiating-coverage template: Figure 1 on the front page is a stock price line chart plotted against a benchmark, correct?**

Correct. In the report template of the initiating-coverage skill, part of the equity-research plugin in Anthropic's anthropics/financial-services repository, Figure 1 sits at the top right of Page 1. It is a line chart of the company's stock price over 12-24 months with a benchmark comparison:

```
Figure 1 - [Company Name] Stock Price Performance
[Line chart showing stock price over 12-24 months with benchmark comparison]
Source: Company data, [Firm Name] estimates.
```

The numbering and attribution are not unique to that chart. The template requires all charts in the initiation report to have figure numbers (Figure 1, Figure 2 and so on) and source lines that credit where the data came from.